**Will the 10-minute limit cut off a long stream?**

*A colleague told me every Claude API call from the Go SDK gets killed at ten minutes, streams included.*

Your colleague is mistaken about streams. The Anthropic Go SDK has two default 10-minute limits, and both apply per attempt. One times out an attempt at a non-streaming Messages request after 10 minutes. The other covers all Claude API requests: the default HTTP client waits at most 10 minutes for the response headers. Neither one caps how long a stream runs in total.

If you want a ceiling on the whole call, supply it yourself by passing a context that has a timeout:

```go
ctx, cancel := context.WithTimeout(context.Background(), 15*time.Minute)
defer cancel()
```

Separately, a started stream fails by default after 5 minutes with no data.